# Fine-grained tool streaming on the Claude API

When Claude calls a tool, it writes the tool's input as JSON. On a streaming request, the Claude API can deliver that input in two ways.

**Buffered streaming** is the standard behavior. The API holds each parameter value, validates it, and only then streams it back. For a large parameter, such as a whole document or a block of code, the client sees nothing until Claude has finished generating that value. A tool gets this behavior when its definition omits the optional `eager_input_streaming` field, unless the request sends the `fine-grained-tool-streaming-2025-05-14` beta header.

**Fine-grained tool streaming** removes the server-side buffering and the JSON validation. The tool's input reaches the client as Claude generates it, which shortens the wait for the first fragment of a large parameter. That shorter wait is why the feature suits latency-sensitive applications. Fragments start flowing the moment Claude begins a parameter, and joined together they form the full tool input. Compared with buffered fragments, they are typically longer and break mid-word less often.

Turning it on takes two steps: set `eager_input_streaming` to `true` on every user-defined tool that needs it, and enable streaming on the request. No new event format is involved, because the fragments travel in the same Streaming messages events that standard tool use relies on.

The speed has a cost. Since nothing checks the input before it is sent, the client might receive partial or invalid JSON. A client using the feature should collect the fragments and protect the JSON parse against failure.